The system prompt for a wedding seating-planner's coding bot has grown repetitive. A developer pasted a new Haiku-specific passage beneath the existing directions about asking a stronger model, and now "give the advice serious weight" appears twice.

The bot is a Claude Haiku 4.5 executor using the advisor tool, a beta Messages API feature (type `advisor_20260301`) for consulting a higher-intelligence model mid-task. Anthropic's Haiku coding block is meant to stand in for the standard timing block and advice block, so those two should be deleted.

Nothing is lost by removing them. The Haiku block already says when to call the advisor and how to treat what comes back. It closes with two further parts: an instruction to consult on design, architecture and risk questions, and a Hard rule requiring a call before the first state-changing action. The swap applies when the executor runs predominantly coding or write tasks, not substantial lookup or retrieval.